Handing an existing project to Claude for migration to Claude Sonnet 5.6 takes one line:

```text
/claude-api migrate this project to claude-sonnet-5-6
```

A developer who would rather see the breakage first, with no files modified, can ask for a report instead:

```text
/claude-api list what breaks moving to claude-sonnet-5-6. Don’t edit code.
```

Both requests name the target by its model ID, `claude-sonnet-5-6`, and both start with `/claude-api`.